**My remote MCP server authenticates with a request header, not a browser login. The OAuth dropdown in the Claude admin console shows several options. Must I pick one?**

Leave it on **None**. That is the right setting for a Claude Desktop managed MCP server that authenticates with request headers, and also for one that needs no sign-in at all. The settings **Auto-register (dynamic client registration)** and **Bring your own client** are for servers whose users sign in to an identity provider with OAuth in the browser. You will also see an entry named **Anthropic-hosted client identity (requires Claude.ai sign-in)** in the same **OAuth** menu of the Enterprise Admin Console, but a header-authenticated server stays on **None**.